From v0.3.296 onward, the TypeScript Agent SDK lets you give one agent a smaller auto-compact window, applied when it runs as a subagent. The window is expressed in tokens, and `100000` is the lowest count you can lower it to. You set it with the `autoCompactWindow` field on the agent's `AgentDefinition`, the object that configures a subagent in code.

```typescript
const agent: AgentDefinition = {
  description: "Use for migration work",
  prompt: "You migrate code.",
  autoCompactWindow: 150000
};
```